**Q: Why do language models default to such bland frontend designs?**

Anthropic's explanation, given in its November 12, 2025 article "Improving frontend design through Skills", is distributional convergence. When a model samples, it predicts tokens from the statistical patterns in its training data. Web training data is dominated by safe design choices, which the article describes as "those that work universally and offend no one." Those choices form the high-probability center of what the model has seen, and according to the article Claude samples from that center when it is given no direction. The visible result, for a request like an unguided landing page, is Inter fonts, purple gradients on white, and very little animation.